Rafael, a crop scientist, has uploaded plot layouts and sample sheets to a Claude project. His analysis code runs on a Linux server at the field station, and he has been moving the same files there by hand so that the code can find them.

Claude Science can take over that step. When Rafael chats in a project, Claude can copy files uploaded to that project to a Linux machine connected with remote control, and code on the machine can then use them. Remote control is the recommended connection method, which links a machine over HTTPS after one command is run on it.

Three conditions define this ability. The chat is in the project, the files were uploaded to that project, and the destination is a Linux machine connected with remote control. Rafael opens his chat inside the project and asks Claude to copy the sample sheets over.